# How to try Claude Desktop on 3P against a Claude Platform on AWS workspace with a key

Claude Platform on AWS is Anthropic's Claude API with billing through your AWS account; Anthropic operates it. These steps connect Claude Desktop on 3P (the app's third-party inference setup) to your workspace using an API key, the method meant for trying the connection.

## Check three prerequisites

- The device runs Claude Desktop 19.9903.0 or later.
- You have a Claude Platform on AWS workspace. Look up its ID and region in the AWS Console under **Claude Platform on AWS > Workspaces**.
- Outbound web identity federation is on for your AWS account. You turn it on once per account.

## Steps

1. In the AWS Console, open **Claude Platform on AWS > API keys** and generate a key. A key from the Claude Console won't work with this provider.
2. Confirm that the key's IAM principal has `aws-external-anthropic:CallWithBearerToken`, along with the other permissions that the provider's IAM policies require.
3. In Claude Desktop, open **Developer > Configure Third-Party Inference…**.
4. In the **Connection** section, set **Inference provider** to **Claude Platform on AWS**.
5. Set **Credential kind** to **Static API key**. If a script on the device will print the key instead, pick **Helper script**.
6. Fill in the connection fields.
7. Click **Test connection**. A passing test shows how many models the app found.
8. Click **Apply Changes**, then **Save & Restart**.

Everyone who uses this key shares it, so requests can't be tied to individual people. An exported configuration file also holds a static key in plain text.